Thinking on Claude Sonnet 5.6 costs output tokens, both on the bill and against the request's limit. A tight limit can therefore run out while the model is still thinking, leaving the Messages API caller with no `text` block to show. The limit is `max_tokens`, spelled `maxTokens` in the Java and PHP SDKs and `MaxTokens` in C# and Go. Code detects this case by reading the stop reason and looking for `stop_reason: "max_tokens"`.